The review-reputation skill in Anthropic's Small Business plugin tells Claude which keywords to use when it searches Gmail for customer complaints. Its example of a bad search looks only for these terms:

```
refund cancel unhappy
```

Claude is instead told to use the full seed list, the set of starting search phrases kept in the skill's `sources.md` file. That list includes phrasings like "took forever" and "never again."